`agents/sandbox-demo.md` is the agent definition file of the Docker self-hosted sandbox demo, found under `managed-agents/self-hosted-sandboxes/docker` in the anthropics/claude-quickstarts GitHub repository. Its YAML frontmatter, the configuration block at the top of the file, sets the agent's name, description and model:

```yaml
name: Self-hosted sandbox demo
description: A general assistant whose tools run in a Docker container you host
model: claude-opus-5-5
```

The demo runs managed-agent sessions on hardware the user controls, with one short-lived Docker container for each session.